Testing sandbox code before December 14, 2026 will not reveal most of the Claude API calls that need to move. Until that date only memory store and memory writes, `mcp_oauth` credential validation, and `mcp_oauth` credential creates or updates carrying a `refresh` block are rejected. The remaining errors arrive in stages afterward, so a request that succeeds in a test can still be on the restricted list and should be relocated anyway. This staged schedule governs `limited` cloud sandboxes in Claude Managed Agents (beta).